`client.messages.create` in the Anthropic Python SDK can call Claude Haiku 5.5 at low effort for time-sensitive work. The request below names the model `claude-haiku-5-5`, sets effort (this model's main control for speed and cost) through `output_config`, and asks for a two-sentence summary of customer feedback. The last line prints the first content block whose type is `"text"`.

```python
client = anthropic.Anthropic()

message = client.messages.create(
    model="claude-haiku-5-5",
    max_tokens=1024,
    output_config={"effort": "low"},
    messages=[
        {
            "role": "user",
            "content": "Summarize this customer feedback in 2 sentences: [feedback text]",
        }
    ],
)
print(next(block.text for block in message.content if block.type == "text"))
```